`client.Messages.NewStreaming()` streams a Claude API Messages response in the Anthropic Go SDK, and for long requests it is preferred to setting a request timeout with `option.WithRequestTimeout()`. The reason lies in the network. A non-streaming request with a large `MaxTokens` can leave the connection idle, and some networks might drop idle connections after a certain period. The request can then fail or time out without any response from Anthropic. A request timeout does not remove that danger, since an idle connection can drop whatever value is chosen.